Claude Opus 5 uses adaptive thinking. Under this mode the model determines on its own how much to think, and the developer influences that choice through the effort parameter, whose Claude API default for this model is `high`. Extended thinking is a different mechanism: it is the manual `budget_tokens` mode found on earlier Claude models.